Ingrid sells furniture online and is laying out a PDF invoice in JavaScript. She needs a colored title, a grey band beneath it and a grid of line items.

The pdf-lib example in the pdf skill reference of the research agent (Anthropic's claude-agent-sdk-demos repository) draws all three. Here `page` comes from `addPage`, `width` and `height` from `page.getSize()`, and the fonts from `embedFont`.

```javascript
page.drawText('Invoice #12345', {
    x: 50, y: height - 50, size: 18,
    font: helveticaBold, color: rgb(0.2, 0.2, 0.8)
});

page.drawRectangle({
    x: 40, y: height - 100, width: width - 80, height: 30,
    color: rgb(0.9, 0.9, 0.9)
});

const items = [
    ['Item', 'Qty', 'Price', 'Total'],
    ['Widget', '2', '$50', '$100'],
    ['Gadget', '1', '$75', '$75']
];

let yPos = height - 150;
items.forEach(row => {
    let xPos = 50;
    row.forEach(cell => {
        page.drawText(cell, { x: xPos, y: yPos, size: 12, font: helveticaFont });
        xPos += 120;
    });
    yPos -= 25;
});
```

Positions near the top are written as `height` minus an offset. The table-like content is two loops: x grows by 120 for each cell, and y drops by 25 for each row.